Dynamic filtering in Claude's web search tool (`web_search_20260209` and later) relies on code execution to filter search results before they reach the context window. The API provisions that code execution automatically. Code execution calls made in this way carry no additional charge, and what applies to them is the standard token cost.